`getCurrentUser()`, `getParticipantsList()` and `isHost()` are the user information methods of a Zoom Meeting SDK Web Component View client. They return the current user, all participants, and whether the user is host. The examples in the partner-built Zoom plugin of anthropics/knowledge-work-plugins call all three directly, without `await`, on the `client` created by `ZoomMtgEmbedded.createClient()`.

```javascript
const currentUser = client.getCurrentUser();
const participants = client.getParticipantsList();
const isHost = client.isHost();
```